Over one session in Claude Cowork, Viktor, a construction project manager, explained how his decision entries are laid out and whose sign-off counts. He was about to paste those instructions into a notes file so that he could retype them next week.

A skill of his own does this better: it saves the task so that it runs with his standards from then on. Viktor first tells Claude his rules, such as the entry format and the sign-off rules, which takes a few minutes of conversation. He then writes:

```
Make what we've done in this task so far into a skill called /decision-log.
```

One step remains. Viktor reviews the skill and saves it if Claude hasn't already done so. Afterwards, /decision-log turns a thread into a log entry according to his rules.